**How do I write "unrestricted" for allowed inference geos in Terraform? The field wants a list.**

Wrap it in a list with one element. On the `anthropic_workspace` resource of the Anthropic Terraform provider, `allowed_inference_geos` sits inside `data_residency` and has the type List of String, so the API value "unrestricted" is expressed like this:

```terraform
allowed_inference_geos = ["unrestricted"]
```

The field holds the inference geos that the Workspace permits. You can either allow all geos with 'unrestricted', which is also the default when the field is omitted, or list specific geos. Removing `allowed_inference_geos` from the configuration after it has been set keeps the current value.